**Q: I ran `sudo modprobe vhost_vsock` yesterday and Cowork in Claude Desktop worked fine. After rebooting my Ubuntu box, the kernel module message is back. I thought that command was permanent?**

It isn't. `modprobe` loads `vhost_vsock` only for the boot you ran it in. To have the module loaded every time the machine starts, write its name to a file under `/etc/modules-load.d/`:

```bash
echo vhost_vsock | sudo tee /etc/modules-load.d/vhost_vsock.conf
```

For the boot you're in now, run `sudo modprobe vhost_vsock` once more and restart the app. This applies to the Claude desktop app's Linux beta, where Cowork runs its longer agentic tasks in a virtual machine and needs that module.